Management rollover and co-invest alter the size of the equity check in a private equity deal, so Claude is told to ask about them when relevant. A second rule concerns presentation: where fees and carry (carried interest) apply, returns should always appear both before and after them, gross and net. Both instructions are among the important notes of returns-analysis, a skill in Anthropic's GitHub repository anthropics/financial-services.